No button to agree to the terms appears anywhere for a developer at a commercial printing shop, who wants a beta for the shop's internal proof-checking tool on Claude Platform on AWS. The card in Anthropic's portal says **View**, and she can't tell whether that is good news.

In the Verification Portal, the label on the **Enterprise Frontier Safeguards** (EFS) card shows where the company stands:

- **Apply** means the company needs to apply for EFS.
- **View** means the company already applied. If the application's page shows **Finish setup**, clicking it leads to the terms. Otherwise, the company waits for the decision.

She opens the application and looks for **Finish setup**. If the portal won't open, or none of these cases explains why the organization has no access, the next contact is the Anthropic account team or Anthropic support.